Claude in Chrome can be connected to Claude Desktop, covering Chat, Claude Cowork, and Claude Code, so that browser actions are controlled from the desktop app. When a chat, task, or session touches a website, Claude can open the browser directly in Chrome and do the work there. It clicks, types, and fills out forms the way a person would, and you do not have to switch windows. The extension is available on paid plans, and acting on websites this way is still risky.